Telling the camera to hold still is still camera direction: "Static camera holding the position steady" is one of the lines to keep out of a Seedance 2.0 reference-to-video (R2V) segment prompt. Lines that move the lens are excluded as well, among them "The camera pulls back gradually", "Slow push-in motion" and "The camera slowly zooms in toward her face throughout the shot". These four don'ts appear in `first-frame-not-camera-motion.md`, a reference file of the QuickDesign skill in anthropics/claude-plugins-community.